Anthropic's algorithmic-art skill, in the anthropics/skills repository, defines three principles about where the value of a generative piece lies. "Process over product" holds that beauty emerges from the algorithm's execution and that each run is unique. "Pure generative art" says the goal is living algorithms, not static images with randomness added. "Parametric expression" says that ideas communicate through mathematical relationships, forces and behaviors rather than through static composition. Claude is told to apply these when writing the algorithmic philosophy, the aesthetic statement that precedes the p5.js code.